**A heavy Claude user suddenly shows zero spend mid-month. Did something wipe their usage?**

*New to the Claude Enterprise admin endpoints, so maybe I'm misreading it.*

Not necessarily. In the Spend Limits API, `period_to_date_spend` is what a member has spent since the current `period` (the monthly enforcement window) began, and it might read `"0"` when the spend reading is temporarily unavailable. That's why the field should be handled as informational rather than transactional: use it to show roughly where someone stands, and don't take a `"0"` as proof of no spend.

Mind the format too. The value is a string in minor units of your billing currency (cents for USD), and it can carry a fractional part, such as `"41280.125"`, so an integer parser would fail on it.